A logistics software vendor deploys its dispatch assistant on whichever cloud each customer already uses. The team wants the app to condense long dispatcher chats at the end of a shift, everywhere it runs.

On-demand compaction lets an application ask Claude for a conversation summary at a time it chooses. The feature is in beta, under the name `compact-2026-09-04`, on these platforms:

- Claude API
- Amazon Bedrock
- Claude Platform on AWS
- Claude Models on Google Cloud, both Anthropic managed and Google managed
- Microsoft Foundry

One path needs special handling. On Amazon Bedrock's `bedrock-runtime`, compaction is available through the InvokeModel API, and the beta is sent in the request body. For customers on that path, the vendor's integration should call InvokeModel and place the beta there.